Anthropic's customer case study on Lyft reports two headline results from Lyft's use of Claude in customer support. Resolution time, meaning how long it takes to settle a customer's support issue, fell by over 87%. Decision-making accuracy improved by over 30%. The case study's title states the first figure directly: "Lyft reduces customer support time by 87% with Claude."